# Keeping Claude going until the whole list is done

Grace, a technical writer, gives Claude Code lists of five or six documentation fixes at once. She has taken to rereading her list after every turn and typing a reminder whenever an item is left over.

A prompt-based hook on the `Stop` event automates that review. With `type: "prompt"`, Claude Code asks a Claude model to judge the situation and return a JSON decision rather than running a shell command. She adds this to a settings file:

```json
{
  "hooks": {
    "Stop": [
      {
        "hooks": [
          {
            "type": "prompt",
            "prompt": "Check if all tasks are complete. If not, respond with {\"ok\": false, \"reason\": \"what remains to be done\"}."
          }
        ]
      }
    ]
  }
}
```

When the model finds unfinished tasks and returns `"ok": false`, Claude receives the `reason` and continues. If the reply also sets `"impossible": true`, Claude Code allows the stop instead.